**Is Anthropic's Cyber Verification Program ever going to cover Mythos, or is it staying limited to Opus and Sonnet?**

Anthropic said it would cover Mythos. On August 21, 2026, the company announced that over the coming weeks it would evolve the Cyber Verification Program to expand safeguarded access to Claude Mythos. Until then, the program had given vetted organizations access to dual-use capabilities and reduced safeguards when using Claude Opus and Sonnet models, for legitimate cybersecurity work on systems they were authorized to protect. The Mythos expansion was stated as a plan on that date, with the access described as "safeguarded" and further details promised for the following weeks.